Dictionary fields are a trap in Claude API structured outputs, the feature that holds responses to a JSON schema. The Python SDK sends `dict[str, float]`, and the TypeScript SDK sends `z.record()`, as an object with no keys. The field therefore comes back as `{}`, and no error is raised. Either list the keys explicitly or model the data as an array of `{key, value}` items.